# Choosing which prompt cache fields to put in a Claude Code status line

Claude Code v2.1.251 and later includes a `prompt_cache` object in the JSON that it sends to a status line script, the shell script whose output appears in a bar at the bottom of Claude Code. The object summarizes how the session's main conversation uses the prompt cache. Because Claude Code derives it from the cache token counts in API responses, it works on every provider. It first appears after the main conversation's first API response, and subagent requests are left out of the statistics.

A short status line usually has room for one or two of these fields. Pick by the question you want answered.

**Is the cache usable right now?** Show `warm`, which tells you whether the cached prefix is still within its TTL (time to live). It reads `false` when the last response reported no cache tokens, even if `caching_observed` is `true`.

**How well has caching worked this session?** Show `hit_ratio`, a number from 0 to 1 that divides cache read tokens by all input tokens this session. That denominator includes cache reads, cache writes and uncached input. The field is `null` while all of those counts are zero, so give it a fallback.

**Is caching being reported at all?** Check `caching_observed`, which says whether any response this session reported cache tokens. A value of `false` means that prompt caching is off, or that your provider or gateway doesn't report it.

**Do you only look occasionally?** Skip the script change and run `/usage`, whose `Prompt cache (main)` line shows the same statistics in the terminal.

When undecided, choose `warm` and `hit_ratio`, the pair that summarizes the cache state most directly.